Two screens in a property management tool need answers grounded in building handbooks. The tenant FAQ screen fetches the relevant passages before it calls the model. The maintenance assistant works differently: it gives Claude a lookup tool and runs the handbook query only when that tool is called. The Go developer wonders whether the second flow needs a separate format for its passages.

It does not. The Claude API accepts `search_result` blocks, which hold text the developer retrieved, in two places: in a user message or inside a tool result (the output an application returns after running a tool). The FAQ screen puts its blocks in the user message beside the tenant's question. The maintenance assistant returns its blocks inside the tool result. In the Anthropic Go SDK, cited text comes back on each response `TextBlock`'s `Citations`.